Low disk space threatens the database when self-hosted Claude Managed Agents runs on Docker Compose, since uncapped session volumes share its disk and a full disk stops it. Watch the disk and free space when little remains, but never by running `docker volume prune --all` on the Docker host, because live sessions sitting between turns would have their files deleted. To see how large each volume is, run `docker system df -v`.